**Q: In Spiral by Every's writing agent, I'd guess Opus is the lead agent and Haiku does the drafting underneath it. Is that the setup?**

A: The roles are the other way around. As Anthropic described it on May 19, 2026, Spiral's lead agent runs on Haiku. It fields incoming requests, poses quick follow-up questions when needed, and then delegates the drafting to subagents running on Opus. When a user asks for multiple drafts, those subagents run in parallel. This writing agent sits behind Spiral's API and CLI, and it uses two features of Claude Managed Agents: multiagent orchestration, where a lead agent delegates to specialists, and outcomes, where output is graded against a rubric.